**Analysis Versus Recommendations in the `talent-scan` Command**

The `talent-scan` command belongs to the chief of staff agent example in Anthropic's `anthropics/claude-cookbooks` GitHub repository, where it is defined in `claude_agent_sdk/chief_of_staff_agent/.claude/commands/talent-scan.md`. That Markdown file starts with front matter, meaning named fields enclosed between `---` lines, and the prompt body comes after it. There are two such fields: `name: talent-scan` and a one-line `description` that reads "Scan the talent market for specific roles and provide hiring recommendations."

The description has two halves, a scan and a set of recommendations, and the prompt body gives Claude a list for each. The table compares them.

| | Analysis list | Recommendation list |
|---|---|---|
| Introduced by | "Analyze and report on:" | "Provide specific recommendations on:" |
| Format | Numbered | Bulleted |
| Entries | Six | Four |
| Conditional entry | The last one | None |

The analysis list asks for findings. Claude is told to report on talent availability in target markets, competitive salary ranges, required skills and experience levels, estimated time to hire, and recommended sourcing channels. Top candidate profiles complete the list, with the condition that they are included only if GitHub is being used.

The recommendation list asks for advice on hiring decisions. Two of its entries are framed as contrasts: "Senior vs. junior hiring mix" and "Remote vs. in-office strategy". The remaining two are compensation packages and interview process optimizations.

Pay shows up on both sides. Competitive salary ranges are something to analyze and report, while compensation packages are something to recommend.